**A missing mode or an ignored "Always allow" setting**

Members of a Team or Enterprise organization may find that "Always allow" doesn't take effect for a write-capable connector tool, because the organization can require approval per task for such tools. They may also see no Auto option in the mode selector, which happens when the admin has switched it off. On these two plans, the admin governs both the availability of Claude Cowork's "Automatically approve" mode and whether new tasks begin in it.